**Questions and answers on managing members with the Claude platform's beta organization Users API**

*Which operations does the API cover?*
There are five endpoints, and they sit under `/v1/organizations/users`. Their names are List Users, Get User, Update User, Remove User and Sign Out User.

*How is a member's role changed?*
Update User does this. A `POST` request to `/v1/organizations/users/{user_id}` updates the organization role of the member with that ID.

*Can Sign Out User be aimed at the user who owns the credential?*
No. When the member named in `POST /v1/organizations/users/{user_id}/sign_out` is the user that the API key or token belongs to, the response is HTTP 400 with the error code `cannot_sign_out_self`.

*Is there a credential that can sign out the primary owner?*
None exists. The organization's primary owner cannot be signed out by any API key or token, and an attempt produces `cannot_sign_out_primary_owner`, also with HTTP 400.

*Why might signing out a membership admin fail?*
Two HTTP 403 errors mention membership admins. The code `cannot_sign_out_membership_admin` appears when the person the API key or token belongs to lacks permission to sign out membership admins. The code `cannot_sign_out_privileged_member` appears when the OAuth token making the request cannot sign out a membership admin.

*Does `cannot_sign_out_privileged_member` cover anyone else?*
Yes. The same error applies when that OAuth token targets a member whose roles grant owner, user management, or identity and access management.